It is Sunday evening, and Priya, who runs a tutoring agency, has an hour to get an AI assistant working with her files and business software. She does not know where it runs or what to type first.

Claude for Small Business runs in Claude Cowork, the desktop app where Claude works directly with a user's files and connected tools. Setup has four steps. Priya installs the plugin. Then she starts onboarding, either by asking Claude in plain words to "help me get set up" or by running the command:

```
/smb-onboard
```

After that, she connects the tools she already uses. The last step is to pick a task for Claude to do first.